In an always-allow Inference hooks archive (Claude Enterprise only), the verdict goes out before the frame, the request body, is stored. Answering first keeps the server's round trip out of the user's critical path. In this Python handler for `http.server`, `save_frame` is your own storage function:

```python
def do_POST(self):
    body = self.rfile.read(int(self.headers.get("Content-Length", 0)))
    verdict = b'{"action": "allow"}'
    self.send_response(200)
    self.send_header("Content-Type", "application/json")
    self.send_header("Content-Length", str(len(verdict)))
    self.end_headers()
    self.wfile.write(verdict)
    save_frame(body)
```

The handler accepts unsigned requests as written, so add signature verification before you enforce.